**Q: I put `compact-2026-01-12` in my betas and assumed it covered every kind of compaction on the Claude API. Isn't it all one beta?**

No, the Claude API has two compaction betas, one for each way of triggering it. Compaction condenses the earlier turns of a long conversation into a summary that takes their place. Compaction at a token threshold, where the request that crosses the limit writes the summary before it answers, uses `compact-2026-01-12`. Compaction on demand, where you send a separate request that returns the summary, uses `compact-2026-09-04`. Choose the beta that matches your trigger. In Python:

```python
THRESHOLD_BETA = "compact-2026-01-12"  # compaction at a token threshold
COMPACT_BETA = "compact-2026-09-04"    # compaction on demand
```

The threshold beta pairs with a `context_management` edit, and the on-demand beta pairs with `compaction={"type": "summarize"}`.